**My Claude Managed Agent runs on a schedule and relies on vaults. Are those covered when Claude Code does its security check?**

Both are. `/claude-api managed-agents-secure`, from the `claude-api` skill bundled with Claude Code, first fetches the guide "Secure your Managed Agents deployment". It then reads these parts of your Claude Managed Agents (beta) setup:

- the agent
- its recent sessions
- its scheduled deployments
- the environments and vaults that those use

Note the word "recent": the sessions it reads are the recent ones. The final report states what the skill did not read, so look there to see where coverage ended. All of this is read-only, and it requires the `ant` CLI set up for the agent's workspace plus a current version of Claude Code.